**Q: I'm building two Claude Code plugins side by side, and one calls a skill from the other. Do I have to publish the helper plugin to a marketplace every time I want to test them together?**

No publishing is needed. Launch Claude Code from your shell and give it both directories, each with its own `--plugin-dir` flag:

```bash
claude --plugin-dir ./my-dependency --plugin-dir ./my-plugin
```

A plugin dependency is another plugin that yours lists in the `dependencies` array of `.claude-plugin/plugin.json`. The copy you load from disk satisfies that entry, so you can skip installing the helper from its marketplace while you develop. Be aware that until the helper is installed from its marketplace, your plugin stops loading in any session where the local copy is disabled or wasn't passed on the command line.